**Does Access Transparency work on Bedrock? What about Google Cloud?**

Amazon Bedrock is not covered. On Google Cloud, the answer depends on who manages the offering. Access Transparency, Anthropic's record of human access to your data by its personnel, excludes the partner-operated platforms: Amazon Bedrock and Claude Models on Google Cloud (Google managed). If you run on either, use that platform's own transparency controls.

Watch the names, because similar-sounding offerings are treated differently. Claude Platform on AWS and Claude Models on Google Cloud (Anthropic managed) are not in that exclusion. On those two, an organization with Enterprise Frontier Safeguards or Enterprise Data Controls gets Access Transparency automatically for a workspace after taking certain steps there.